The **Create key** button in the Claude Console may be missing or disabled, or the Console may say that you don't have permission to create a Developer API key (the secret used to call Claude). In each case, ask an organization admin. The admin has three possible fixes: change your role, change the key creation settings, or create a service account key for your workload. The key creation settings are on the Console's Security page.